Marek facilitated a Model Context Protocol (MCP) Interest Group, a forum for discussion and knowledge-sharing, that had been meeting long before new governance rules arrived. When he heard about a formal process for starting groups, he began drafting an application as though his group were brand new.

That application was unnecessary. SEP-2149 (MCP Group Governance and Charter Template, created 2025-01-15, now Final) grandfathered in the Working Groups and Interest Groups that existed when it was accepted. They were recognized as valid groups and did not need to re-apply through the formation process defined in Section 1.9 of the SEP.

One obligation did apply. Each existing group had to create a charter conforming to the template in Part 2 of SEP-2149 within 8 weeks of acceptance. Marek's effort belonged in that charter, since groups that produced none within the 8 weeks would be considered inactive and subject to retirement.